Building an admin dashboard that spans all users of a Zoom account calls for Admin OAuth, with `meeting:read:admin` as an example scope. Letting an individual manage only their own meetings calls for User OAuth instead, where the example is `meeting:write`. A scope here is a permission requested during OAuth authorization. Both recommendations appear in `skills/general/references/scopes.md`, the scopes reference of the partner-built Zoom plugin for Claude in anthropics/knowledge-work-plugins.